**I always figured token counting in the Anthropic Python SDK was for message text only, so tool schemas can't be measured. True?**

Not true. Client tools, meaning tools you describe with a `name`, `description` and `input_schema`, can be passed to `client.messages.count_tokens` in `tools`, alongside `model` and `messages`.

```python
client = anthropic.Anthropic()

response = client.messages.count_tokens(
    model="claude-opus-5-6",
    tools=[
        {
            "name": "get_weather",
            "description": "Get the current weather in a given location",
            "input_schema": {
                "type": "object",
                "properties": {
                    "location": {
                        "type": "string",
                        "description": "The city and state, e.g. San Francisco, CA",
                    }
                },
                "required": ["location"],
            },
        }
    ],
    messages=[{"role": "user", "content": "What's the weather like in San Francisco?"}],
)

print(response.json())
```

With `claude-opus-5-6`, the result is `{ "input_tokens": 403 }`. Server tools are different: apart from the advisor tool, including one returns an error.